Claude Code cloud sessions, which run on cloud infrastructure, can take on tasks in any GitHub repository the user has access to. The repository does not need to be cloned locally, and the user does not need to set up a development environment. That makes cloud sessions useful for projects the user contributes to only occasionally and for exploring codebases the user is still learning.